**Troubleshooting: HTTP 403 when counting tokens on Claude Models on Google Cloud (Anthropic managed)**

*Symptom.* A cost-estimation script calls `GET /v1/models` successfully, then receives HTTP 403 on this request:

```
POST /v1/messages/count_tokens
```

*What the error means.* On Claude Models on Google Cloud (Anthropic managed), every API route requires one permission from the `claude.googleapis.com` service. Google Cloud IAM returns a 403 when the caller is missing the permission for the route being called. Success on one route says nothing about another.

*Likely cause.* The script's identity holds `roles/claude.viewer`. That role consists of the `get` and `list` permissions on workspace resources. It explains why the model listing worked: `models.list` authorizes `GET /v1/models`, `models.get` authorizes `GET /v1/models/{model_id}`, and the Admin, User and Viewer roles all have both.

Token counting may feel like a read, but its permission is `messages.countTokens`, which is neither a `get` nor a `list`. Viewer cannot count tokens, and it cannot send messages either.

*A related trap.* Counting and sending use separate permissions. `POST /v1/messages` needs `messages.create`, while `POST /v1/messages/count_tokens` needs `messages.countTokens`. Holding one is not the same as holding the other.

*Fix.* Grant the script's identity `roles/claude.user`. Of the three predefined roles, only User and Admin include the two Messages permissions, and User is the smaller of those. After the change, the script keeps its ability to list models, since User includes everything in Viewer.